**Q: 400 from `sessions.update` when changing tools. Status checked right before the call: `idle`. What else blocks it?**

Check for an open workflow run. Claude Managed Agents (beta) rejects an agent update with a 400 error whenever a workflow run is open on the session, and that holds even when the session is `idle`. A paused run counts as open just as a running one does.

Sending `user.interrupt` won't clear the block, because an interrupt doesn't end a run. There are two ways forward: send a `user.message` event that asks the agent to stop its runs, or wait until every run has ended. Then retry the update on the `idle` session.